**POST and GET on `/anthropic/v1/sessions` (Claude Managed Agents, Amazon Bedrock)**

The path `/anthropic/v1/sessions` serves two operations in the beta Claude Managed Agents API for Amazon Bedrock, and the HTTP method decides which one runs. A POST request is Create Session and makes a new session. A GET request is List Sessions and returns the list of sessions.

```
POST /anthropic/v1/sessions
GET  /anthropic/v1/sessions
```